**Sites that Claude uses without asking**

From version 19.28495.1 of Claude Desktop on third-party (3P), Claude can work on most sites in the built-in browser with no approval prompt, signed-in pages included, in tasks and on-device Code sessions. Three kinds of site still trigger a prompt: those on Anthropic's financial sites list, those on the organization's private network (some exceptions apply), and those flagged for confirmation by the site safety check. Listing a flagged site in `builtinBrowserAllowedDomains` under the `block` policy removes its prompt. Older versions prompt regardless. The behavior belongs to two permission modes, Auto mode and bypass permissions mode.